A platform engineer at a hotel chain names gateway routes for readability, so Claude Opus 4.8 is published as `frontdesk-mail`. Reservation agents report that their mail app offers no models to pick.

The name is the cause. Claude for Outlook, connected through an LLM gateway with `gateway_api_format: anthropic`, reads the model family and version from the model ID itself. A gateway alias, meaning a custom name that routes to a model, is accepted only when it includes the whole Anthropic model ID of the supported model behind it. Outlook supports Claude Opus 4.7 or later and Claude Sonnet 5 or later.

Text before or after the ID is fine, as in these accepted aliases:

```
prod-claude-opus-4-8
claude-sonnet-5-eu
```

The engineer renames the route so that both family and version remain in it, with the version written in hyphens, and lists the new alias in `GET /v1/models`.